Empty cells give a row nothing to size itself around, so a row without a fixed height shrinks to almost nothing. Claude is told to prevent this on printable lesson pages by giving an explicit height to any row that a person writes in. The figure is roughly an inch and a half for a student's cell, rising to as much as two inches for the youngest students. The rule comes from `k12-lesson-differentiation`, the lesson-tiering skill in anthropics/k12-teacher-skills.